**Automating the check after a container update**

An elevator maintenance firm's developer is scripting updates to the Docker host that links Claude to the service-call log. His script looks for one success line from the proxy and then reports that all is well.

One line isn't enough. After the containers of a Claude Enterprise MCP tunnel are recreated on Docker Compose, the tunnel client has its own log to inspect, from the install's deployment directory:

```bash
docker compose logs tunnel-client
```

Two things have to be true of that output. It must contain `relay authenticated`, and it must contain no `at capacity` line. If either condition fails, the cause is to be found among the documented tunnel client errors. His script should test for both, in addition to `mcp-proxy listening` in the proxy's log, before it declares success.